**Comprehensive over brief, specific over generic**

Two quality principles, comprehensive over brief and specific over generic, guide Claude when it writes the operational and statistical parts of a clinical protocol. The text is adapted to the particular intervention and indication, while structure and regulatory requirements come from the selected template. For data, Claude draws on the existing protocol draft, the Phase 1 clinical research summary, the intervention metadata and the sample size results. These are the instructions for Sections 8-11 in the clinical-trial-protocol skill, published in the anthropics/life-sciences GitHub repository.